**Design note: automating Claude telemetry destinations**

*Goal.* Provision OpenTelemetry destinations from code. A destination holds the OTLP endpoint and the authentication headers that Claude uses to deliver spans.

*Creation.* The Python SDK call is below, and we store the returned `id`.

```python
client = anthropic.Anthropic()

destination = client.organization.telemetry_destinations.create(
    endpoint_url="https://gateway.example.com/otlp",
    headers={"authorization": "Bearer YOUR_OBSERVABILITY_API_KEY"},
    traces={"content_mode": "metadata_only"},
    workspaces={"type": "all"},
)
```

The remaining lifecycle is handled by other methods of the telemetry destinations API: list, test, change, delete, and add or remove one workspace.

*Content size.* The request should also set `traces.max_content_bytes`, measured in bytes and sized to what the observability platform will take. Tooling written in Go or C# names the field `Traces.MaxContentBytes`. In Java or PHP it is `traces.maxContentBytes`.

*Rotation on the Claude API.* The observability key in `headers` changes periodically. The job that updates it authenticates with an `org:admin` token belonging to an admin-role service account, not with an API key. Should the API refuse a key, the destination goes on using its previous credentials, and deliveries break when the observability platform revokes them.

*Variant for Claude Models on Google Cloud (Anthropic managed).* Authentication there uses Google Cloud credentials, with a choice of SDK, CLI or HTTP requests. Scripts that call HTTP directly target the organization-level base URL ending in `/claudeOrganization/invoke`. Scripts that use the `ant` CLI must not run `ant auth login`, and they must clear CLI credentials, including `--profile` and `ANTHROPIC_API_KEY`.